Six kinds of agreement work each have a named skill in one Claude marketplace plugin. Ready-to-use templates come from agreement-starter-pack, and shared vocabulary comes from agreement-workflows. Making a reusable template falls to build-gen-template, while compare-contract-versions reports changes between two versions. Building e-signature into an application is covered by embed-signing-in-your-app, and extract-contract-dates produces a dated list of deadlines. All six are listed for the Propper plugin.